**With the ANJU Singapore property plugin, I assume Claude just types my whole request into the site's search box as free text?**

Not by default. ANJU Singapore Property Search teaches Claude to work from ANJU's search filters first: Claude takes your request and sets those filters from it. Plain-words search is the fallback, meant for use only when the filters can't express what you asked for. The plugin also teaches Claude to show you how ANJU read the request, so the interpretation is visible to you. ANJU is the site at anjuspace.com, and the searches cover Singapore homes for sale and for rent, namely HDB flats, condos, executive condos and landed houses.